"How do I know whether to show the sign-in button at all?" asks a freelance engineer who is building a Zoom App for an event-planning firm. He wants people to grant access from inside the Zoom client, but only where that flow can run.

That flow is In-Client OAuth. According to the zoom-apps-sdk skill in the partner-built Zoom plugin for Claude (in anthropics/knowledge-work-plugins), it is available when the list of supported APIs includes `'authorize'`. The check matters because not all Zoom Apps SDK APIs are available in every running context, meaning the surface of the Zoom client where the app is loaded. The skill's running-contexts guide gets the list from `zoomSdk.getSupportedJsApis()` and shows the button only when the test passes:

```javascript
const { supportedApis } = await zoomSdk.getSupportedJsApis();

if (supportedApis.includes('authorize')) {
  // In-Client OAuth is available
  showAuthButton();
}
```

If `'authorize'` is absent, `showAuthButton()` is never called.